**Tunnels API and the endpoints it supersedes**

The Tunnels API from Anthropic, which is in research preview, supersedes an earlier set of endpoints in the Admin API. Those Admin API endpoints live at `/v1/organizations/tunnels`, and they remain available during a migration window. The newer API uses paths that begin with `/v1/tunnels`, requires the header `anthropic-beta: mcp-tunnels-2026-06-22`, and may change without a deprecation period.

```text
Superseded (Admin API):  /v1/organizations/tunnels
Tunnels API example:     /v1/tunnels/{tunnel_id}/certificates
```